`mount_path`, `url` and `authorization_token` accompany `'type' => 'github_repository'` in the entry that mounts a GitHub repository into a Claude Managed Agents (beta) session. The entry is a session resource, meaning an item of the session's `resources` array. `url` points at the repository, `mount_path` says where it is mounted, and `authorization_token` is a GitHub token such as `ghp_...`. As an array in the Anthropic PHP SDK:

```php
$repo = [
    'type' => 'github_repository',
    'url' => 'https://github.com/org/repo',
    'mount_path' => '/workspace/repo',
    'authorization_token' => 'ghp_your_github_token',
];
```